# Troubleshooting Claude Code: `claude plugin install` can't load the marketplace registry

**Symptom.** A Claude Code plugin command stops with either `Failed to load marketplace configuration` or `Marketplace configuration file is corrupted`.

**Background.** A marketplace is a source from which plugins are installed. Every plugin marketplace you have added is recorded in one registry file, `~/.claude/plugins/known_marketplaces.json`. Commands that need this registry, `claude plugin install` among them, fail when Claude Code can't use the file.

**Diagnosis.** The wording tells you what kind of damage to look for:

| Message | State of the file |
| :- | :- |
| `Failed to load marketplace configuration` | It exists, but it isn't valid JSON or can't be read. An empty file belongs in this row. |
| `Marketplace configuration file is corrupted` | It parses as JSON, but the contents don't match the registry schema. |

An empty registry produces this output from `claude plugin install`:

```text
✘ Failed to install plugin "my-plugin": Failed to load marketplace configuration: JSON Parse error: Unexpected EOF
```

**Version note.** `claude plugin install` reports this failure from v2.1.246 onward. Earlier versions of Claude Code didn't report it.

**Fix.**

1. Open `~/.claude/plugins/known_marketplaces.json` in an editor.
2. For the first message, repair the JSON. For the second, correct the entries that the message names as not matching the schema.
3. When repair isn't possible, delete the file or replace everything in it with `{}`.
4. After such a reset, add each marketplace again:

```bash
claude plugin marketplace add <source>
```